**A failed scan does not end the pipeline run**

A new plugin build comes back with a `fail` assessment in its `content_scan`. The release pipeline saves that version's ID and leaves it unpromoted, since promotion is open only to builds whose scan is `null` or `completed` with `pass` or `warn`. The run still sets the served version, sending the ID of the version it wants served. In the Claude Enterprise Plugins API, each such run starts by noting the plugin's `latest_version_id` and uploading through `POST /v1/organizations/plugins/{plugin_id}/versions`.